An associate handles a dispute in which one client wants a tougher stance than the firm's usual, and a different partner must sign off. He also wants to know where the drafts will land and whether files from other clients' cases get pulled in.

With matter workspaces enabled, the cease-desist skill in Anthropic's ip-legal plugin (claude-for-legal repository) loads the active matter's `matter.md` for matter-specific overrides, such as a posture override or an approver override. Matter-level overrides beat the practice default. Outputs are written to the matter folder:

```
~/.claude/plugins/config/claude-for-legal/ip-legal/matters/<matter-slug>/
```

On other cases, the skill tells Claude never to read another matter's files unless `Cross-matter context` is `on`. The associate's tougher posture and alternate approver therefore belong in that matter's `matter.md`.